At the end of each semester, Tomás tidies up his university department's Slack setup. His cleanup script should rename some of the access sets that Claude uses in course channels, swap a connector on two of them, and remove the ones for cancelled courses. He can't find API calls for the last two steps.

Those access sets are Claude Tag Bundles: named collections of connectors, Plugins, repositories, credentials, and domains for a Slack channel or workspace. A Bundle can be created and edited either in claude.ai or through the Claude API's beta Claude Tag organization API. Two actions exist only in claude.ai: changing a Bundle's connectors and deleting a Bundle.

Tomás therefore scripts the renames with `POST /v1/organizations/claude_tag/bundles/{bundle_id}` and does the connector swaps and deletions in claude.ai. Some Bundles are managed in claude.ai, and an API update of one returns HTTP 400.